**Sync interval: units, default and minimum per SDK**

The sync interval is the `EnvironmentWorker` option that limits how often a self-hosted Claude Managed Agents (beta) worker reconciles attached memory stores with their local directories. It defaults to 15 s and cannot be shorter than 5 s. Each SDK spells and measures it differently:

| SDK | Option | Unit |
|---|---|---|
| Python | `memory_sync_interval` | seconds |
| TypeScript | `memorySyncIntervalMs` | milliseconds |
| Go | `MemorySyncInterval` | duration |

Lowering it narrows the window in which memory can be stale, and the price is a higher number of memory-store requests.